# Glossary for Claude's browser use tool

**Browser use tool.** A Claude Platform tool with which Claude navigates webpages, reads them, and interacts with them. The browser is one that the developer's application runs. Claude has two ways of working with a page: by structure, meaning the accessibility tree, elements, forms, and tabs, and by appearance, meaning screenshots and viewport coordinates.

**Client toolset.** The kind of tool that browser use is. Anthropic defines it, and one `tools` entry of type `browser_toolset_20260801` brings in the whole group.

**Member tool.** One action inside the toolset, for example `navigate`, `read_page`, `left_click`, or `screenshot`. Claude receives 27 by default, and enabling the optional members adds four.

**Executor.** The part of your application that drives the browser and produces tool results. All member calls run through your own browser automation, with none running at Anthropic.

**Server tool.** A tool that the API runs for you. The web fetch tool and web search tool are server tools, so there is no browser to operate. They are the lighter option for reading pages you can point Claude to or for finding sources on the web.

**`browser_state` block.** A content block inside a `tool_result`. The result of a `navigate` call uses it to report the tab that was loaded, through a `tabs` list whose entries look like this:

```json
{"tab_id": "tab-1", "title": "Documentation", "url": "https://example.com/docs", "active": true}
```

**Reference.** A label attached to every element in the text returned for `read_page`, such as `[ref_4]` in `button "Search" [ref_4]`. Claude can act on the reference directly and skip finding the element in a screenshot.